Your Anthropic account team is the contact for two problems that can arise while selecting storage for Enterprise Frontier Safeguards, in beta on Claude Models on Google Cloud (Anthropic managed). The first is that the Claude Console doesn't show **Safety Case and Transcript storage**; reach out before you save. The second is that the Claude Console refuses your bucket; reach out before you connect another one.